**Fields in the Stop Work 200 response**

The Stop Work endpoint of the Claude API (beta) stops a work item in a self-hosted environment, and its example 200 response shows the work resource. It has `id`, `type`, `state`, `environment_id`, `data`, `metadata` and `secret`, plus six timestamps: `created_at`, `acknowledged_at`, `started_at`, `latest_heartbeat_at`, `stop_requested_at` and `stopped_at`.

```json
{
  "id": "id",
  "acknowledged_at": "acknowledged_at",
  "created_at": "created_at",
  "data": {
    "id": "id",
    "type": "session"
  },
  "environment_id": "environment_id",
  "latest_heartbeat_at": "latest_heartbeat_at",
  "metadata": {
    "foo": "string"
  },
  "secret": "secret",
  "started_at": "started_at",
  "state": "queued",
  "stop_requested_at": "stop_requested_at",
  "stopped_at": "stopped_at",
  "type": "work"
}
```